**Q: I'm new to this. With Claude Ultra, can I give Claude a bigger job, like putting together a quarterly report and a slide deck, or is it only quick back-and-forth questions?**

Bigger jobs are supported. On the Claude Ultra plan, you can hand Claude longer, multi-step tasks, meaning work that takes several stages to finish. Reports, spreadsheets, and presentations are examples, so both your quarterly report and your slide deck fit. Once you hand over the work, Claude keeps going on it in the background. This is one of the key benefits of Ultra, a paid plan for individual consumers, alongside 10 times the Pro plan's usage every week and access to Claude Code.